A crossword publisher generates clues with Claude Opus 4.6 and has a settings file with dials for how adventurous the wording gets. Before moving to Claude Opus 5.6, the developer resets every dial to its default and assumes the requests are now harmless.

Those dials are the sampling parameters `temperature`, `top_p` and `top_k`, and resetting them isn't enough. Sending any of the three to Claude Opus 5.6 can return a 400 error, even at the default value. Code coming from Claude Opus 4.6, Claude Opus 4.5 or Claude Opus 4.1 should remove them from the request and steer the model through the prompt:

```python
client.messages.create(
    model="claude-opus-5-6",
    max_tokens=1024,
    messages=[
        {
            "role": "user",
            "content": "Write five playful, very different clues for ORBIT.",
        }
    ],
)
```

This Python request states the desired variety in words and carries none of the three parameters.